Removing a Slack workspace's connection to Claude Tag starts the deletion of that workspace's Claude Tag data immediately, so an admin should understand the consequences before doing it. Access bundles (the sets of credentials and repositories bound to Slack, a workspace or a channel) survive the removal. To find the control, open the Slack page in the Claude Tag admin settings, stay on the `General` tab, and look under `Connected workspaces`, where every connected workspace has its own `Disconnect`.